**Why project tags follow the clock**

A project tag is a label that a Claude Enterprise organization puts on a claude.ai project. It pairs a tag key, the category to report on (`cost_code`), with a value (`CC-4410`). The Admin API for these tags is in beta. Reports attribute usage to whatever value the project held at the moment the usage occurred, and several practical rules follow from that.

Tags don't reach backward. If a team works in a project for a week and the tag arrives on the eighth day, the first seven days aren't counted under the value. The remedy is to tag the project before anyone starts working in it.

Removal opens a gap that never closes. In the Python SDK, a tag comes off when the update call gives its key `None` (JSON `null`):

```python
client = anthropic.Anthropic()

project_tags = client.beta.organization.apps.projects.tags.update(
    "claude_proj_01KGp4eZNug9ri4kE35RSppq",
    tags={"team": None},
)
```

The response holds the tags that are left. Whatever is used while `team` is absent remains untagged, even after a later request restores it. Restoring is impossible when the tag key or the value has been archived.

Reports also trail behind writes: a change can need some hours to reach them. Coverage has limits of place as well as time, because a project's tags apply only to usage inside that project, and only in some Claude products.

The results appear on the spend by project or tag page under **Organization settings** in claude.ai (`https://claude.ai/admin-settings/usage/projects`). Group the view by a tag key to get usage and cost for each value. Those totals take in tags on chats and sessions along with tags on projects.